Turning off streaming is a fallback in self-hosted Claude Managed Agents that covers two model gateway problems:

- The gateway refuses streamed calls and can't be made to accept them, so every turn fails.
- The gateway buffers replies and its buffering can't be turned off, so only long replies fail.

In both cases, fixing the gateway comes first. The fallback involves raising the gateway's and proxies' read timeouts, using the `gateway` provider, and setting `inference.gateway.streaming` to `false`.